**What reports can I get for an event through the Zoom Events API?**

The Reports tag in the Zoom Events API holds seven operations, and every one is a GET. Six live under `/zoom_events/events/{eventId}/reports/`. Appended to that prefix, the paths and their operation IDs are:

- `chat_transcripts` (`ChatTranscriptsReport`)
- `custom_reports/{customReportId}` (`getCustomEventReport`)
- `event_attendance` (`EventAttendanceReport`)
- `sessions/{sessionId}/attendance` (`SessionAttendanceReport`)
- `survey` (`EventSurveyReportApi`)
- `ticket_registration` (`EventRegistrationsReport`)

The seventh is the VOD (video on-demand) channel registration report, which sits under a hub path instead. These paths appear in the Events reference of the partner-built Zoom plugin for Claude, which mirrors Zoom's official API Hub OpenAPI document.